`BetaBrowserStateChangeDownloadCompleted` is a state change in the `browser_state` block of the Claude API's beta Messages endpoint, which describes the caller's browser after a browser toolset member call. It reports a file download that finished during the call and uses the same `download_id` as that download's `download_started`. A download that finished during the call that started it is reported without a prior `download_started`. Each result may contain at most one state change per `download_id`.